Small businesses, small teams and organizations making an initial implementation of AI agents need a minimum viable level of security. Anthropic's "Zero Trust for AI Agents" calls that entry level the Foundation tier. Whether it is enough without further controls depends on the size and needs of the organization: it might match the organization's risk tolerance, but Anthropic says that for most it will only meet risk requirements at the scale of small businesses and teams.